**Inherited a codebase full of Claude API betas. How do I avoid surprises?**

*The previous owner left last week. I see several names in `anthropic-beta` headers and have no idea how she heard about changes, or whom she asked when things broke.*

Updates to beta features appear in the Claude Platform release notes, so make those part of your regular reading. It matters because the names in `anthropic-beta` enable experimental features, which may get breaking changes with notice, be deprecated or be removed. They may also have different rate limits or pricing and may not be available in all regions. List the betas your code sends and check the release notes for each one. For help with a production issue, the contact is support, at https://support.claude.com/.